"It works for me, but my cofounder gets a message that the app is in testing." The developer of a houseplant-care app hears the same thing from two friends, and her logs show `access_denied` whenever they return to her site.

Nothing is broken. With Sign in with Claude, a beta service whose behavior can change, every new OAuth app created in the Claude Console begins in testing. In that state, sign-in is open only to the app's test users, a short list of approved people. She gets through because whoever creates the app is a test user from the start. Her cofounder and friends aren't on the list yet. She can add them under **Test users** on the app's **Settings** tab, or publish the app for review so that any Claude user can sign in.